Tunde, an operations analyst at a freight company, has been studying AI behavior one theme at a time. He has finished the sections on Next Token Prediction, Knowledge, Working Memory and Steerability in the Claude Academy course "AI Capabilities and Limitations". He now wants to see the separate themes brought together and to find out where to go afterward.

The closing section of the same course addresses both wishes in its title, "Putting it all together and next steps". It contains two lessons. "When Properties Collide" comes first, and "Next Steps" follows it. Tunde reaches the section at academy.claude.com right after the lesson "Try It Out: Steerability". When he has finished "Next Steps", the Course Quiz is the next item in the course.